**The weather report in oncall-kit**

The weather report is an opt-in standing report in Anthropic's oncall-kit, offered during the Interview phase of the `oncall-setup` skill. Skipping it is the default, and status then stays on-demand. Opting in adds three things to `ONCALL.md`: the cadence targets, the report-page binding, and the mood tier-boundary table. That table holds the two base signals and the human-set boundaries mapping each to `sunny`, `partly_cloudy`, `overcast` or `stormy`. The weather skill refuses to run without it.